**Four ways to write a message with Conversations & SMS for GoHighLevel**

MakeBox's plugin Conversations & SMS for GoHighLevel has four skills, or named tasks, that involve writing something. They differ in channel, in starting material and in who reads the result.

| Skill | What it produces | Channels | Approval named in its description |
|---|---|---|---|
| reply-in-conversation | An answer inside one conversation, based on the whole thread | SMS, email, WhatsApp, Instagram, Facebook or live chat | Yes, before sending |
| use-message-templates | A saved template filled with one customer's details | SMS or email | Yes, before sending |
| schedule-message | One message set for a later date and time | SMS or email | Yes |
| comment-for-team | An internal comment that only the team sees | A comment on the conversation | Not stated |

The reply-in-conversation skill names the longest list of channels, six in all. It composes its answer from everything in the thread and sends it once the user has approved.

With use-message-templates, the starting point is text that already exists in GoHighLevel. The skill finds the saved SMS or email template, inserts the details of a single customer, shows the filled result and sends it after approval.

Timing is what sets schedule-message apart. Besides setting one SMS or email for a later date and time, it shows which scheduled messages wait for a person and cancels them, after approval.

The comment-for-team skill has a different audience from the other three. Its note goes into the GoHighLevel conversation but is visible to the team alone, and it can include a mention of a colleague if the user wants one.